**Q: Migrating from the Claude API to Microsoft Foundry hosted on Anthropic. Do we lose Resumable Messages on any model?**

No, both have the same list. Resumable Messages, which continue a paused response with a resumption token, are in beta on the Messages API (header `resumption-2026-10-08`) for these models:

* Claude Fable 5.2, 5.1 and 5
* Claude Mythos 5.2, 5.1 and 5
* Claude Opus 5.6, 5.5, 5 and 4.8
* Claude Sonnet 5.6, 5.5 and 5
* Claude Haiku 5.5

That list holds on the Claude API, on Microsoft Foundry (hosted on Anthropic), and on Claude Models on Google Cloud, whether Anthropic managed or Google managed. Microsoft Foundry (hosted on Azure) is a different case with a shorter list, which has no Claude Fable or Claude Mythos models and no Claude Opus 5.6.